# The Allotrope Simple Model: Purpose and Shape

The Allotrope Simple Model, or ASM, is a JSON-based standard for representing laboratory instrument data with semantic consistency. Anthropic's knowledge-work-plugins repository on GitHub describes it in an ASM schema overview, a reference file of the instrument-data-to-allotrope skill inside the bio-research plugin.

An ASM document is hierarchical and divides into two parts. The manifest links the file to ontologies and schemas. The data part holds the actual measurements, organized by technique. The overview's skeleton shows both:

```json
{
  "$asm.manifest": {
    "vocabulary": ["http://purl.allotrope.org/voc/afo/REC/2023/09/"],
    "contexts": ["http://purl.allotrope.org/json-ld/afo-context-REC-2023-09.jsonld"]
  },
  "<technique>-aggregate-document": {
    "device-system-document": { ... },
    "<technique>-document": [
      {
        "measurement-aggregate-document": {
          "measurement-document": [ ... ]
        }
      }
    ]
  }
}
```

The first top-level key, `$asm.manifest`, is the manifest. It carries two lists: `vocabulary`, here pointing at `http://purl.allotrope.org/voc/afo/REC/2023/09/`, and `contexts`, here pointing at `http://purl.allotrope.org/json-ld/afo-context-REC-2023-09.jsonld`.

The second top-level key is named after the technique, with `<technique>` standing as a placeholder in `<technique>-aggregate-document`. Two children sit under it. One is `device-system-document`. The other is `<technique>-document`, an array. Each entry of that array wraps a `measurement-aggregate-document`, and inside that is a further array, `measurement-document`. A reader looking for measurements therefore descends from the aggregate document, through the technique array and the measurement aggregate, to the `measurement-document` list.